Editors at a news site want automatic crops around the subject of each press photo. Their developer would prefer not to guess what happens to a photo once the Claude API receives it.

The most reliable method is to shrink the photo before sending it, to exactly the size that Claude would choose. That is the largest size with the same aspect ratio that fits two limits: 2576 px on the long edge and 4784 visual tokens for Claude 4.7 and later models, or 1568 px and 1568 tokens for all others. Tokens are counted as `ceil(width / 28) * ceil(height / 28)`. With the 1568 limits, a 1920x1080 photo is sent at 1456x819. Claude's coordinates then apply to that file as they are. To crop the original, the site clamps them to the resized dimensions and computes `x * original_width / resized_width`, likewise for y.